Claude Opus 5.6 (`claude-opus-5-6`) is where most workloads on the Claude API should begin. The step up from it is Claude Fable 5.2 (`claude-fable-5-2`), Anthropic's most capable model open to all customers, which is built for demanding reasoning and long-horizon agentic work. The trigger for that step is evidence from evals: run Claude Opus 5.6 at a higher effort level first, and switch only when the results still fall short.